The ski season is over, and a resort booking service will barely use its agents until autumn. The developer wants the automated reviews of those agents to stop, and expects to need server access and a restart, which she doesn't have.

Stopping the checks is a console action. In self-hosted Claude Managed Agents, she opens the **Risk detection** page in the console on the server, clicks **More actions**, and then clicks **Turn off risk detection**.

That stops the checks, and it may be all she needs. Turning the feature off on the server as well is a separate step: someone sets `serve: false` under `risk_detection` in the settings file and applies the change. Anyone taking that further step should first resume the paused agents that need to run again, because the console can't resume them afterward.